# Questions and answers on monitoring a Claude Managed Agents session

**Where do token counts appear?**
At two levels. Per request, the `span.model_request_start` and `span.model_request_end` observability events come with `model_usage` token counts. Cumulatively, the session's `usage` field reports `input_tokens`, `output_tokens`, `cache_read_input_tokens` and a `cache_creation` breakdown into 5-minute and 1-hour entries, with 5 minutes as the default cache TTL.

**What else does `usage` hold?**
It includes `list_cost` in whole US cents at public list rates, `active_seconds` and `server_tool_use` counts. The snapshot is also sent as a `session.usage` event right before every idle. It tracks cost without limiting it; a cap needs a session budget.

**How can a client see what the agent is doing?**
Agent events show it: `agent.message`, `agent.thinking`, `agent.tool_use` / `agent.tool_result`, `agent.mcp_tool_use` / `agent.mcp_tool_result` and `agent.custom_tool_use`. Automatic context compaction appears as `agent.thread_context_compacted`, and multiagent traffic as `agent.thread_message_received` / `agent.thread_message_sent`. Outcome grading is visible through `span.outcome_evaluation_start`, `_ongoing` and `_end`.

**What do the four statuses mean?**
`running` is active work, `rescheduling` is a transient retry, and `idle` is waiting for input or tool confirmation. `terminated` signals an unrecoverable error or an archived session. A session that completes its task becomes `idle`.

**Does hitting the budget end the session?**
No. The budget, a per-session spend cap, sends the session to `idle` with `stop_reason: budget_reached` and keeps its history and sandbox. Raising the budget resumes it, as does removing it with `null`, which cannot be undone. All multiagent threads share one cap, and deployments copy theirs onto each run.